**Annotated listing: the four fields of a Managed Agents session request in Go**

The listing starts a session with the beta `client.Beta.Sessions.New` method of the Anthropic Go SDK. It assumes that `agent` and `environment` were both created beforehand, because a session only connects objects that exist.

```go
session, err := client.Beta.Sessions.New(ctx, anthropic.BetaSessionNewParams{
    Agent: anthropic.BetaSessionNewParamsAgentUnion{ // A
        OfBetaManagedAgentsAgent: &anthropic.BetaManagedAgentsAgentParams{
            ID:      agent.ID,
            Version: anthropic.Int(agent.Version),
        },
    },
    EnvironmentID: environment.ID,                       // B
    Title:         anthropic.String("Auth module review"), // C
    AsyncTools: anthropic.BetaManagedAgentsSessionAsyncToolsParamsUnion{ // D
        OfEnabled: &anthropic.BetaManagedAgentsSessionAsyncToolsEnabledParams{},
    },
})
if err != nil {
    panic(err)
}
```

**A. `Agent`.** Agents are versioned, and this variant names an ID together with a version number, so the session uses precisely that version. The ID is assigned directly, while the version passes through `anthropic.Int`. Projects on Go SDK 2.16.0 or earlier write the variant with a trailing "s", `OfBetaManagedAgentsAgents`.

**B. `EnvironmentID`.** This links the session to an existing environment. Like an agent's `Name`, it needs no helper function.

**C. `Title`.** The title is wrapped in `anthropic.String`, the same helper that an agent's `System` prompt uses. The third helper in these params, `anthropic.Bool`, appears on the `Enabled` field of a tool's configuration.

**D. `AsyncTools`.** Async tools are enabled here, as part of session creation. The field's type is a union, and pointing `OfEnabled` at an empty `anthropic.BetaManagedAgentsSessionAsyncToolsEnabledParams` struct turns the feature on.